**Routine's too easy now. Start over from scratch with Claude?**

There's no need to. Continue the conversation and ask Claude to adapt the routine you have. It can progress the difficulty with harder variations, more resistance or additional exercises that build on what you've mastered. It can also swap out exercises that aren't working, or scale things back after a setback. Describe what changed, for example: "I can do the full sets without much effort now. Progress this routine to the next level and keep it appropriate for continuing knee rehab." If the routine is for injury recovery or pain management, show the revised version to your doctor or physical therapist before starting it.